**Q: What environment do I need to create so that my Managed Agents sessions can pick up skills from a mounted repo?**

Create an Anthropic-hosted one, with the config type `anthropic_cloud`. Claude Managed Agents discovers repository skills only there; self-hosted sandboxes don't clone GitHub repositories. With the Python SDK and the `managed-agents-2026-04-01` beta:

```python
import anthropic

client = anthropic.Anthropic()

env = client.beta.environments.create(
    name="repo-skills-demo",
    config={"type": "anthropic_cloud", "networking": {"type": "unrestricted"}},
    betas=["managed-agents-2026-04-01"],
)
```

This example sets networking to `unrestricted`. The call itself says nothing about skills. Pass `env.id` as `environment_id` when you create a session that mounts a GitHub repository, and the repository's root `.claude/skills/` directory is scanned at session start.